**Full access and Grid-shared channels in Claude Tag**

**Full access** is a value of Claude Tag's **How should Claude work in channels with guests** setting, and only an organization Owner can choose it. Setting it on a scope (a channel, a workspace, or the **Slack** page) removes the guest check there. A Slack channel shared across an Enterprise Grid still doesn't act like a single-workspace one. When its workspaces connect to different Claude organizations, Claude refuses. When they all share your one Claude organization and **Respond in all channels** is on, Claude replies using only the organization's default access and settings.